# Handover memo for the analyst taking over Claude adoption reporting

You are inheriting a weekly report fed by the Claude Enterprise Analytics API. Four definitions explain most of the questions people will send you.

**Who is active.** A user needs to meet only one of three tests on a given day: sending a chat message in Claude, having a Cowork session with tool use or message activity, or having a Claude Code session with tool use or git activity. The Claude Code session can be local or remote, but it must be associated with our Claude Enterprise organization.

**Why product counts overlap.** Chat and Cowork unified, which brings Cowork's features into claude.ai chat, has three counters of its own in activity summaries: `chat_cowork_unified_daily_active_user_count`, `chat_cowork_unified_weekly_active_user_count`, and `chat_cowork_unified_monthly_active_user_count`. Someone counted there can also be in the chat or Cowork counts for the same day or window. A colleague who used plain chat early in a monthly window and moved to the unified experience later can be in both monthly numbers, so never add them to get a headcount.

**What a row of zeros means.** Every user-activity record includes each per-product metric object, such as the Office Agent or Cowork metrics. An unused product shows zero counts and never a `null` object, so seeing the object tells you nothing about adoption. Chat and Cowork unified is the exception: deployments that do not offer it leave its fields out. A `null` in an individual field means the value is unavailable, so leave that cell blank.

**Why connector names look shortened.** The connector usage endpoint normalizes names across sources. When someone asks about `mcp-atlassian`, `atlassian_MCP`, or `Atlassian MCP server`, look under `atlassian`.